Concrete deliverables in the Model Context Protocol (MCP) community, meaning Specification Enhancement Proposals (SEPs), reference implementations and code, are the output assigned to one particular group type. A contributor who wants to help produce that kind of work, and who is ready to contribute actively as the rules expect, is looking for a Working Group, abbreviated WG. SEP-2149 (created 2025-01-15, Final status) describes Working Groups this way, as a historical record of the governance design that was accepted.